Most jobs at a subtitle-editing studio suit the shared agent, but one documentary needs a different model, its own house-style instructions and another set of skills. The developer's plan was to open the conversation as usual and patch those values a moment later.

With Claude Managed Agents (beta), the patch comes too late. A session update cannot touch `model`, `system` or `skills`. To depart from the agent's values for one session, pass agent configuration overrides in the request that creates the session. The `inference_geo` pin, which is part of the model configuration, follows the same timing. It is set when the agent is saved, or it is set or cleared for a single session through a `model` override at creation. The studio's code should collect the documentary's settings first and create the session with them included.